`ConvertYUV420ToRGB(YUVRawDataI420* data, unsigned char* rgbBuffer)` is the Zoom plugin's example function (anthropics/knowledge-work-plugins) for converting a Zoom Video SDK I420 frame to RGB for real-time display. For the pixel at (x, y) it reads luminance at `y * width + x` and reads both U and V at one shared index, `(y / 2) * (width / 2) + (x / 2)`. The plane buffers are `char*`, so each value is cast to `unsigned char` before use.

```cpp
int yIndex = y * width + x;
int uvIndex = (y / 2) * (width / 2) + (x / 2);
int Y = (unsigned char)yBuffer[yIndex];
int U = (unsigned char)uBuffer[uvIndex];
int V = (unsigned char)vBuffer[uvIndex];
```